A group DM is a Slack direct message among several people. Once members add Claude Tag to one, Claude acts with its own service accounts, and the work bills to the organization's usage balance. Two limits govern the cost: the organization-wide spend limit caps group DM work together with channel work, and the **Default spend limit** applies to each group DM.